"First checks" in the On-Call Kit's example merge-queue triage reference (Anthropic's anthropics/oncall-kit, fictional worked example) is an ordered list of four steps. Step one compares queue depth with throughput. Step two asks whether the pull request at the head of the queue is stuck. Step three builds a timeline of what changed in the window. Step four is a merge wave check. The steps run in that sequence, and the heading adds a stopping rule: "stop when the timeline explains the symptom."